Anthropic's guide "How to create Skills" (November 19, 2025) names two ways that a skill's description can go wrong. The description is the field in a SKILL.md file that determines when Claude activates the skill. If it is overly generic, the result is inappropriate activation: the skill switches on when it should not. If it is missing use cases, the result is missed activations: the skill stays off when it was needed.